An MCP resource function, the code behind data that people attach to messages, executes on every attachment. That makes it useful to fetch from the system that actually keeps the data, such as a booking system. Suppose planners move a design talk from 10:30 to 11:00 in that system. The next person who attaches the agenda in Claude Code receives 11:00, since the function asks for the agenda again.